# Finding exact MCP milestone dates

Proposal authors and SDK maintainers who need a real deadline for a Model Context Protocol (MCP) specification release do not have to count backward from the release date themselves. The schedule expresses milestones as intervals in calendar months before release, but the exact date of each one is announced when planning for that release starts. MCP release managers post these dates on the releases page: https://voting.modelcontextprotocol.io/p/releases.